**Which baseline figures should I have in hand before iterating?**

*Baseline is done. What do I calculate before round 1?*

Three numbers, all taken from the baseline at the rep count you actually ran. This check belongs to the `/claude-api hillclimb` workflow for improving a Claude-powered app against a fixed eval.

1. **Noise floor** on the metric you are targeting: the half-width of the paired-difference confidence interval at your current n cases × R reps.
2. **Headroom**: the ceiling minus the baseline.
3. **Smallest improvement you would act on.**

Put them side by side before changing anything. The comparison tells you whether the eval can detect the win you want, because a noise floor larger than either of the other two means that it cannot.